An `intent.md`, the markdown proto-spec that kicks off development in Anthropic's AI-native SDLC (software development lifecycle) playbook, can enter the process by three routes. A person may have an idea, someone may file a ticket, or an alert may surface an incident. The handling does not change with the route: whether the intent originates from an event trigger or from an agent, the product owner reviews the agent-written file and corrects it before it is committed.